In an incident thread, three developers agree that the afternoon release broke checkout. The incident lead, Tomás, wants to confirm that before anyone rolls back.

The first check in the deploy-rollout triage reference, an example playbook in Anthropic's On-Call Kit, is "Timeline first." From the `deploys` feed and the `flags` change history, Tomás lists everything that changed in the 2 hours before onset: deploys, flag ramps, config template changes and infra rollouts. He pins the onset minute from metrics before reading any thread, because the reference calls onset "the most discriminating fact you will get all incident."

If the blamed deploy turns out to have happened after the metric moved, and onset was taken from a thread rather than data, the reference says it usually means human memory dated the onset wrong. The fix is to re-run the timeline from the metric's first bad minute.